Tobias, a game developer, has an empty folder open and wants to teach Claude his studio's level-review routine. He needs to know which files are mandatory and which can be left out.

The skill-creator guide in the plugin-dev plugin (anthropics/claude-plugins-official) gives the layout of a skill, a self-contained package that extends Claude's capabilities. Only one file is required, `SKILL.md`. It must have YAML frontmatter with both a `name` and a `description` field, and it must have Markdown instructions. Bundled resources are optional and go in three directories: `scripts/` for executable code, `references/` for documentation loaded into context as needed, and `assets/` for files used in output.

```
skill-name/
├── SKILL.md (required)
├── scripts/
├── references/
└── assets/
```

A folder holding only a complete `SKILL.md` meets the requirements.